**I'm going through the Windmill HR connector's tools in Claude. What covers feedback, and can a feedback request be cancelled?**

A request can be cancelled: the list includes `feedback_requests_cancel`. The Windmill HR connector names nine feedback tools:

```
feedback_create
feedback_delete
feedback_edit
feedback_load_visibility_setting
feedback_query
feedback_requests_cancel
feedback_requests_create
feedback_requests_query
feedback_shoutouts_load_config
```

Going by their names, four of them create, delete, edit and query feedback, three create, query and cancel feedback requests, and two load the visibility setting and the shoutouts configuration. Together they correspond to the connector's feedback feature: giving feedback and shoutouts, requesting feedback about team members and querying what has been shared.